**Checking a team's needs against the Pathmode listing**

Suppose a product team uses AI agents for development and is deciding whether to look at Pathmode, a plugin in the Claude marketplace. Pathmode links agents to the team's Intent Layer and offers them strategic context, dependency graphs and implementation prompts. The team can compare each of its needs with what the listing states.

**Agents need to know what to build and within what limits.** The Pathmode MCP Server, the part that connects the agents, supplies structured specifications made up of objectives, outcomes, constraints and edge cases.

**Agents need to see how work items depend on one another.** The listing describes dependency graph analysis that covers cycles, bottlenecks and the critical path.

**Agents need the wider strategy.** Workspace strategy context is the third thing that the server provides. Four tool names refer to context, the workspace or a constitution: `export_context`, `sync_context`, `get_workspace` and `get_constitution`.

**Agents need a prompt to start implementing.** Implementation prompts are part of the plugin's summary, and the one tool with "prompt" in its name is `get_agent_prompt`.

Those five context, prompt and workspace tools appear in the listing's tool list by name only, so matching a tool to a need here rests on its name. A team whose needs line up will find an "Add to Claude" link on Pathmode's marketplace page.